**Removing the Reader role doesn't cut the link**

A developer at a hotel-booking company wants to disconnect an old Azure subscription from the company's Anthropic organization. His workaround is to remove the Reader role that Anthropic was given on the subscription during linking, expecting the connection to fall away with it. The subscription remains linked.

This is how a linked cloud account behaves in Anthropic's Verification Portal. The verification access, which is the permission you grant in your cloud so that Anthropic can verify the account, can be revoked at any time. Revoking it does not unlink anything: the account stays linked. The same holds for an AWS account and a Google Cloud project.

Unlinking is a separate action that you can't perform yourself. To end the link, he contacts his Anthropic account team or Anthropic support.